A finance operations lead at a mid-sized firm has installed a ready-made Claude Code plugin, but it talks about tools and channels her team doesn't use. She wants it to fit her company without rewriting it by hand.

The skill built for this job is cowork-plugin-customizer, part of the cowork-plugin-management plugin in Anthropic's knowledge-work-plugins GitHub repository. Its purpose is to customize a Claude Code plugin for a specific organization's tools and workflows. It covers two starting points. One is a generic plugin template that is being set up for the first time. The other is a plugin that has already been configured and needs tweaking or refining.

Its description lists requests that should invoke it, including "customize plugin", "set up plugin", "configure plugin", "tailor plugin" and "customize plugin connectors". She needs to make the request in the Cowork desktop app, which the skill requires.